Quarterly version enforcement windows should be checked again before release updates to an iOS app that uses the Zoom Meeting SDK. Teardown needs attention as well: the app should leave the meeting, release SDK resources cleanly, and remove its listeners and subscriptions during component or app teardown. These points appear under "Confirm Cleanup + Upgrade Posture" in the Meeting SDK iOS 5-Minute Preflight Runbook of the partner-built Zoom plugin for Claude.